**Decision guide: what to do with each `stop_reason` in a Python streaming tool loop**

After `response = stream.get_final_message()`, a hand-written Claude API tool loop in Python must decide whether to run tools, resend, finish or fail. The `stop_reason` field of the response explains why the turn ended. The guidance assumes tools declared with `"eager_input_streaming": True`, the setting that streams tool inputs as they are generated. Check the cases in this order.

| Condition | Meaning | Action |
| --- | --- | --- |
| `pause_turn` | A server-side tool reached its iteration limit | Append the assistant turn and send again, with no tool result |
| `schema_enforcement_failed` | The output never matched the schema | Raise; run nothing |
| `end_turn`, `refusal`, or no `tool_use` blocks | Nothing to execute | Leave the loop |
| `max_tokens` with tool blocks | The tool input is truncated | Raise; retry with a larger `max_tokens` |
| Any other value except `tool_use` | Early stop | Raise and report the reason |
| `tool_use` | Tool calls are ready for validation | Validate, then run |

```python
if response.stop_reason == "pause_turn":
    messages.append({"role": "assistant", "content": response.content})
    continue
if response.stop_reason == "schema_enforcement_failed":
    raise RuntimeError("output never matched the schema")

tool_uses = [b for b in response.content if b.type == "tool_use"]
if response.stop_reason in ("end_turn", "refusal") or not tool_uses:
    break
if response.stop_reason == "max_tokens":
    raise RuntimeError("tool input truncated; retry with a higher max_tokens")
if response.stop_reason != "tool_use":
    raise RuntimeError(f"stopped early: {response.stop_reason}")
```

Two rows are traps because the content can look runnable. A refusal may interrupt a `tool_use` block partway through its input. A `max_tokens` stop leaves a partial input that still parses as a valid object. In both cases a tool block is present and must stay unexecuted. Only `tool_use` reaches the execution code.